**`organization_ids[]` on List projects**

`organization_ids[]` is an optional array-of-strings query parameter on the Compliance API's List projects endpoint, `GET /v1/compliance/apps/projects`. It filters the results by organization. Two identifier forms are accepted: an ID of the form `org_...` (for example `org_abc123`) or an organization UUID (for example `abc12345-6789-0abc-def0-123456789abc`). The IDs can be enumerated with `GET /v1/compliance/organizations`.